Amazon Bedrock supports Claude Managed Agents in beta, for all models, with one limitation on the agent toolset, the product's eight built-in tools. Two of the eight are not available on Bedrock: `web_fetch`, which fetches content from a URL, and `web_search`, which searches the web for information. The limitation does not name the remaining six: `bash`, `read`, `write`, `edit`, `glob` and `grep`.